**I assumed every delta in a streamed Claude response is just a chunk of text. Is there another kind?**

Yes. A delta is an incremental change to a content block while a Claude API response streams, and text is only one kind. The reference answers in the Claude Cookbook's retrieval augmented generation guide, published July 2, 2024, named two delta types: `text_delta` and `input_json_delta`.

Both names mattered in that guide's recorded evaluation. When Claude 3 Haiku generated an answer that identified the text delta and described the rest only as "other delta types (not specified)", the Claude 3.5 Sonnet judge marked it incorrect for failing to name `input_json_delta`. A stream parser written on the assumption that all deltas are `text_delta` overlooks the second type.